**Which Claude models take a fixed thinking budget?**

Before relying on a fixed thinking budget, check the model ID in the request. Two Opus models accept one (`claude-opus-4-6` and `claude-opus-4-5-20251101`), as do `claude-sonnet-4-6`, `claude-haiku-4-5-20251001` and `claude-mythos-preview`. These five make up the supported list for extended thinking, the deprecated Claude API setting for earlier models in which `budget_tokens` sets the budget.